**I turned off `javascript_exec` and locked down egress. Can Claude still run scripts?**

*Our agent uses the beta browser toolset in Anthropic's TypeScript SDK. I figured those two measures ruled out script execution and local file access.*

Both remain possible through URL schemes. A `javascript:` URL runs script in the current page even when `javascript_exec` is off. A `file:` URL lets Claude read files on the browser host. Egress rules, the network restrictions on your container, stop neither one.

The SDK doesn't check schemes in TypeScript or Python, so your driver (the code that operates the browser) has to refuse `javascript:`, `file:`, and any other scheme that you don't intend it to open. Most drivers need only `http` and `https`.